"How much did that lookup consume?" is the question behind a fact-checking desk's new dashboard. Its assistant lets Claude search the web and fetch articles, and the developer planned to fill the dashboard by measuring each request before it goes out.

That plan doesn't work for these requests. The Claude API's `messages/count_tokens` method returns an `invalid_request_error` when a request includes server tools such as web search, web fetch, code execution or tool search. It does the same for the MCP connector. The advisor tool is the only server tool that it accepts.

The number that the dashboard needs arrives after the call. For requests that use server tools or MCP servers, the Messages API response reports the tokens used in its `usage` object. The developer sends the request, reads `usage` from the response, and records that value for each fact check.